**Q: One of Claude's web searches came back with a long list of hits and another one errored out. How many uses did I just pay for?**

One. Claude's web search tool is metered per search, so a search counts as a single use whether it returns a couple of results or many. A search that fails with an error is not billed. On the Claude API, billed searches cost $10 USD per 1,000, plus standard token costs for search-generated content.

The response reports the number of searches in `usage.server_tool_use.web_search_requests`:

```json
{
  "usage": {
    "input_tokens": 105,
    "output_tokens": 6039,
    "cache_read_input_tokens": 7123,
    "cache_creation_input_tokens": 7345,
    "server_tool_use": {
      "web_search_requests": 1
    }
  }
}
```